An agriculture-sensor company already issues identities to its backend services with SPIRE, the open-source SPIFFE reference implementation. It now wants a crop-report generator to call the Claude API with those identities, and the operator needs to know what to change on the server.

For Workload Identity Federation, the setting to confirm is `jwt_issuer` in `server.conf`. It must point at the public URL of the SPIRE OIDC Discovery Provider, the helper that publishes the trust domain's signing keys. SPIRE copies the value into the `iss` claim of each JWT-SVID, the signed identity token, and Anthropic matches that claim against the registered issuer.

```text
server {
    trust_domain         = "prod.example.com"
    jwt_issuer           = "https://oidc-discovery.prod.example.com"
    default_jwt_svid_ttl = "5m"
    # ...
}
```

This shows only the settings relevant to federation. The `5m` lifetime equals SPIRE's built-in default and sits below Anthropic's default 1-hour maximum.